**Q: Before I read the code, how is a service plugin in claude-tag-plugins laid out?**

Every service plugin in the `anthropics/claude-tag-plugins` repository uses one structure:

```
<service>/
├── .claude-plugin/plugin.json   # Manifest
└── skills/<service>-api/
    ├── SKILL.md                 # How to connect and core operations
    ├── references/              # Full endpoint catalog, read on demand
    └── scripts/                 # Executable helpers (where present)
```

The manifest is `.claude-plugin/plugin.json`. Inside `skills/<service>-api/`, the file `SKILL.md` explains how to connect and describes the core operations. The `references/` folder holds the full endpoint catalog, which is read on demand. The `scripts/` folder contains executable helpers, and it appears only in the plugins that have them.